Out of curiosity, a data engineer at a solar installer re-ran last Tuesday's query for Claude organization events and got one more record than her warehouse held. Her fifteen-minute ranges join end to end, so she can't see where it slipped through.

The cause is indexing time. When polling the Compliance API's Activity Feed by window, an activity that indexes (becomes queryable) after its window has closed never appears in a later window, because its timestamp falls below every later `created_at.gte`. Clean tiling doesn't prevent this.

The guard has two parts. First, deduplicate on the activity `id`, so that reading a record twice is harmless. Second, pick one way to look back:

- Widen each new window so it overlaps the previous one by a few minutes.
- Run a periodic reconciliation pass that re-queries an older window.

She makes `id` the table's unique key and starts each window five minutes earlier.